**Our team has some workloads on AWS and some on Google Cloud. Are Managed Agents session threads limited to Anthropic's own API?**

They aren't limited to it. Session threads, the per-agent threads of a Claude Managed Agents multiagent session, are offered on four platforms:

- Claude API
- Amazon Bedrock
- Claude Platform on AWS
- Claude Models on Google Cloud (Anthropic managed)

On the AWS side, both Amazon Bedrock and Claude Platform on AWS are included, and Google Cloud is covered through the Anthropic-managed offering. The status is beta on all four platforms and on every model. Threads are always on within Managed Agents, and the required beta header is `managed-agents-2026-04-01`.